A developer at a travel startup is building an agent that researches itineraries and writes them to files. She has read that Claude Managed Agents is in beta, so she starts writing a wrapper that would inject a beta header into every SDK call.

That wrapper is unnecessary for ordinary Managed Agents calls. Managed Agents is the Claude Platform feature that runs the agent loop on Anthropic's orchestration layer and provisions a container per session, where the agent's tools execute. It is in beta, and the Anthropic SDKs set the required beta headers automatically on its calls. She can call methods under `client.beta.agents` and `client.beta.sessions` without adding anything.

A blanket wrapper could also cause errors, since `managed-agents-2026-04-01` must not be added to memory store calls. One case does need a manual header: filtering `client.beta.files.list` by `scope_id`.